**Why a HIPAA-ready organization doesn't have Claude's spreadsheet**

Organizations that have a HIPAA-ready configuration can't yet use the spreadsheet built into Claude. This exclusion is separate from the usual on/off setting that Owners and Primary Owners on Team and Enterprise plans find in Organization settings > Artifacts, under Templates. The product in question is Claude Sheets, still in beta, and its unavailability to these organizations is one of its current data-control limitations.